**Is Inference hooks a library I add to my app, or does the traffic flow the other way? And who is allowed to use it?**

The traffic flows from Anthropic to you. An Inference hooks integration is an AI security server, meaning an HTTPS service that you build and Anthropic calls. For every governed request, Anthropic sends your server a signed `POST` that carries the conversation transcript, and your server replies with a verdict: allow or deny. Your side of the work is receiving those requests, verifying their signatures and returning decisions.

Availability is limited to Claude Enterprise organizations. No other kind of organization can use Inference hooks, so confirm that yours is on Claude Enterprise before you start building the server.